**Why does Pendo's Novus exist, and how is the work split between Claude and Pendo?**

Anthropic's customer Q&A with Pendo frames the problem this way: as teams ship faster with AI, "the gap between what's deployed and what's understood grows." It says Novus, Pendo's product that detects and fixes usability issues in customer applications, exists to close that gap automatically.

On the division of labor, the Q&A assigns three things to Claude: the infrastructure, the reasoning and the tool routing. With those handled, it says, Pendo's team can focus on what it knows best, which is turning real user behavior into better products.